**I got a `compaction` block whose `content` is `null`. Can I still throw away the history before it?**

Don't. With compaction at a token threshold (`compact_20260112`) on the Claude Messages API, `content: null` means no summary was generated. The API ignores that block and nothing has been compacted, so you need to keep the original messages.

Normally, when the block does carry a summary, you can drop the messages that come before it. Async tools add one exception: if a call was still running at the block, meaning its latest result before the block has `status: "running"`, those earlier messages have to stay. So check two things before trimming: that the block has a summary, and that no async call was running at it.